An online chess academy is launching a game-review coach and needs a fresh Claude workspace for it. The academy's encryption key is restricted to an approved list, and the developer feels stuck: the workspace should be on the list before it gets the key, yet the workspace doesn't exist.

The way through is to create the workspace without the key. With an AWS KMS key limited to specific workspaces in Anthropic's customer-managed encryption key (CMEK) setup, a workspace's compartment ID, its identifier in the key policy, must be added before the key is attached.

So the developer creates the workspace with no key, opens the Claude Console's Data retention page, selects the workspace from the dropdown menu at the top and copies the Compartment ID under Encryption key. That ID goes into the `kms:EncryptionContext:anthropic:compartment_uuid` array of the `AllowAnthropicCMEKCrypto` statement. Attaching the key comes last.